**I don't have an SSH key on GitHub and would rather not make one just for plugins. Can I force HTTPS?**

Set the environment variable `CLAUDE_CODE_PLUGIN_PREFER_HTTPS=1`. Normally, when you add a marketplace with the GitHub shorthand, as in `/plugin marketplace add your-org/your-marketplace`, Claude Code probes SSH first. With the variable set, it skips that probe and clones over HTTPS directly. Leave it set after the marketplace is added, because individual plugins can need it too. An entry with a `github` source, or a `git-subdir` source written in `owner/repo` form, calls for the same variable on a machine with no GitHub SSH key. For a private repository, you also need an HTTPS credential already stored in your git credential helper.